A real-estate analytics firm has spent weeks tuning two valuation agents. Reading through a finished background job, an engineer notices that part of the work went to agents nobody on the team had created.

This is the default in Claude Managed Agents (beta). A dynamic workflow, the program an agent writes to run many agents in phases, may define agents of its own, because `workflows.inline_agents` in the `multiagent_20261001` block defaults to `{"type": "enabled"}`. Setting it to disabled stops that:

```text
workflows: {"type": "enabled", "predefined_agents": [...], "inline_agents": {"type": "disabled"}}
```

The firm lists its two valuation agents in `workflows.predefined_agents`, the list of existing agents that a run can use. With inline agents disabled, that list needs at least one agent, or the request is a 400. The `multiagent_20261001` type isn't accepted on Amazon Bedrock.